**My toolchain is current, yet `cargo add anthropic` in this older repo still pulls 0.0.x. What else could it be looking at?**

Look at the `rust-version` setting of the project itself. Anthropic's official Rust SDK (in beta, starting at 0.1.0) requires Rust 1.94.1 or later plus a C compiler. If either the toolchain or the project's `rust-version` is too old, `cargo add anthropic` selects the 0.0.x community crate, which has a different interface.

Fix it in this order: remove the wrong crate, update whichever of the two is out of date, and add the crate again.

```bash
cargo remove anthropic
# update the toolchain or the project's rust-version
cargo add anthropic
```

Afterward, confirm that the version you received is 0.1.0 or higher.